**Do I have to checkpoint my agent's progress myself in case the spend cap trips halfway through a long task?**

The cap itself doesn't call for that. A Claude Managed Agents (beta) session that reaches its budget is not terminated. It goes idle with a `stop_reason` of `budget_reached`, and its history and sandbox are preserved like those of any other idle session.

To carry on, change or remove the budget with a session update. An accepted update automatically resumes the work that the budget paused. A changed cap must be strictly greater than the list cost consumed so far. One exception applies: a workflow run paused by an interrupt stays paused until you send a `user.message` asking the agent to continue its runs.